**Switching to `rbac_groups` mode with nothing configured**

A switch to `rbac_groups` mode in Claude Code managed settings has a side effect when the organization has no RBAC Group settings and no default settings. In that case the organization settings are copied into a new default as part of the same write, so members keep the settings they had. The copy does not follow later changes to the organization settings. The switch is made with `POST /v1/organizations/claude_code/managed_settings/configuration`, a beta Claude API endpoint for Claude Enterprise organizations only.